"Your own certificates", for an MCP tunnel in Claude Enterprise, has one mandatory part and one optional part. The mandatory part is the certificate authority (CA), which you always create. The optional part is the server certificate for the proxy in the tunnel stack, the software you deploy. Skip it and you are on the "your own CA" option, where the stack's setup component issues and renews that certificate. Create it and you are on the "your own server certificate" option.